Halfway through porting a veterinary clinic's appointment agent to Terraform, a developer has the old JSON request bodies open and is tempted to paste them in with the colons swapped for equals signs. That shortcut is unsafe with the Anthropic Terraform provider (`anthropics/anthropic`, in beta, so breaking changes are expected), because its shapes can differ from the Claude API's.

The API marks a variant with a `type` field. The provider makes the type the key of an object, so the API's `{"type": "auto"}` becomes `{ auto = {} }`. Inside the Claude Managed Agents toolset, each `configs` entry is keyed by the name of the tool it configures:

```hcl
tools = [{
  agent_toolset_20260401 = {
    default_config = { permission_policy = { auto = {} } }
    configs = [
      { web_fetch = { enabled = false } },
    ]
  }
}]
```

The developer should take argument names from each resource's page on the Terraform Registry.